**Q: I figured I had five full minutes after Claude finishes answering to reuse the cached prompt. Our long report generations keep missing, though. Why?**

The window opens earlier than you assumed. A default prompt cache entry on the Claude API lasts 5 minutes, measured from the start of the request that writes or reads it, not from the end of that request's response. Generation time is spent from the same allowance. If a report takes 4 minutes to stream, the next request that reuses the same cached prefix has to start within roughly 1 minute of that response completing. Each time the cached content is used, the entry is refreshed, and that refresh carries no additional cost.